**How to Get a Copy of a Claude Team Plan Invoice and Check Its Details**

These steps apply to Claude Team plans purchased directly on the web. There are two routes to a past invoice.

*From email.* Anthropic sends the invoice automatically after every charge, to the organization's billing email address or addresses. Open that inbox and search for the subject line "Your receipt from Anthropic." If the invoices should go to a different address, or to more people, contact Anthropic's Support team, which handles changes to the billing email and the list of recipients.

*From the account.* An organization owner can open any invoice directly:

1. In the organization's account, find the Invoices section.
2. Click "View" beside the invoice you need. A new Stripe tab opens.
3. In that tab, click "Download invoice."

Once the invoice is open, look at the name and address. Both were taken from the organization's payment method as it stood when the invoice was issued. If invoices should carry another name, an owner goes to Organization settings > Billing, adds or updates the payment method, and checks "Use a different name on invoices."

That change will not alter the copy you just downloaded. Anthropic can't edit or reissue an invoice after it has been issued, so a wrong detail on a past invoice stays as it is. Whatever an owner updates in Organization settings > Billing shows up on the next invoice and on those that follow.